While adding a translation specialist to Anthropic's Agent SDK workshop (anthropics/agent-sdk-workshop), a freelance developer named Hana copied the same sentence, "Use this when text needs translating," into both text fields of her definition. Now she can't tell where the instructions about tone and accuracy belong.

They belong in `prompt`. In a sub-agent's Python `AgentDefinition`, `prompt` is the system prompt of the sub-agent itself, the specialist to which the main agent hands work. Because the sub-agent is the one reading it, the text takes the sub-agent's perspective and typically opens with "You are a...". Guidance for the main agent on when to delegate goes in `description`. Hana's new version begins:

```python
prompt=(
    "You are a professional translator. You will receive text "
    "and a target language. Produce an accurate, natural-sounding "
    "translation."
),
```